`CMA_SCHEDULER__CLAIM_POLL_INTERVAL` is the environment variable for `scheduler.claim_poll_interval`, a scheduling setting of self-hosted Claude Managed Agents that applies only with `store.backend: postgres`. It is the interval at which a server with a free turn slot looks in the database for waiting work. The default is `1s`, and the shortest accepted interval is `50ms`. Servers that use `store.backend: memory` aren't affected by it.